**So I shouldn't count on a scheduled overnight pulse run refreshing the dashboard by itself?**

Correct. The Claude for Manufacturing plugin's `live-dashboard.md` states that unattended publishing is unverified. Whether a session started by a schedule, with nobody watching, can publish and update artifacts has not been tested. Until it is, a scheduled pulse run checks for the artifact tools like any other run, and falls back when they are absent, giving the page in the conversation and saying the dashboard was not updated. Skills are told never to claim that a scheduled run published anything, since only that run's own tool results say what happened.